MongoDB Atlas hosts the database cluster for the March 2024 Claude Cookbook tutorial on building a RAG system with Claude and MongoDB. Setup begins by registering for a free Atlas account, or signing in to an existing one. Selecting "Database" in the left-hand pane opens the Database Deployment page, where "+Create" makes a new cluster. Once the cluster is deployed, its "Connect" button shows connection options for various language drivers. The Python host's IP must be whitelisted; 0.0.0.0/0, which allows any IP, is an option when creating proofs of concept.